The "Advanced Table Extraction" example in Anthropic's `pdf` skill (anthropics/skills repository) combines pdfplumber with pandas to export PDF tables to Excel. Each non-empty table becomes `pd.DataFrame(table[1:], columns=table[0])`, with the first row as header. If any tables were found, they are joined with `pd.concat` and saved with `to_excel`.

```python
import pdfplumber
import pandas as pd

with pdfplumber.open("document.pdf") as pdf:
    all_tables = []
    for page in pdf.pages:
        tables = page.extract_tables()
        for table in tables:
            if table:  # Check if table is not empty
                df = pd.DataFrame(table[1:], columns=table[0])
                all_tables.append(df)

# Combine all tables
if all_tables:
    combined_df = pd.concat(all_tables, ignore_index=True)
    combined_df.to_excel("extracted_tables.xlsx", index=False)
```